**`WorkloadIdentity` in the Anthropic Rust SDK's credential search**

`credentials::WorkloadIdentity` is the credential used at step two of the search that the Anthropic Rust SDK's `build` method runs when neither `ANTHROPIC_API_KEY` nor `ANTHROPIC_AUTH_TOKEN` is set. It follows the profile named by `ANTHROPIC_PROFILE` and precedes the active profile. The step applies only if `ANTHROPIC_FEDERATION_RULE_ID`, `ANTHROPIC_ORGANIZATION_ID` and one of `ANTHROPIC_IDENTITY_TOKEN_FILE` or `ANTHROPIC_IDENTITY_TOKEN` are set. With placeholder values:

```sh
export ANTHROPIC_FEDERATION_RULE_ID="<rule id>"
export ANTHROPIC_ORGANIZATION_ID="<organization id>"
export ANTHROPIC_IDENTITY_TOKEN_FILE="<path to token file>"
```